**Reading a long output stored outside the approved folders**

Mateo administers a third-party deployment of Claude Desktop and limits local coding work to a short list of project directories. A developer spotted Claude reading a file outside that list, right after a command that produced a very long output, and asked Mateo whether the limit was broken.

It wasn't. The limit is the `allowedWorkspaceFolders` setting. For third-party deployments, v6.6395.0 (2026-11-17) changed it in local Code sessions: Claude can use the Read tool on a long tool result that its own session saved, even though that file lies outside the listed folders.

The exception as released is narrow. It names the Read tool, a long tool result, and the session that saved it. Mateo doesn't need to add the location of that saved file to `allowedWorkspaceFolders` for Claude to read it.